**`browser_batch` timeout in Claude in Chrome**

`browser_batch` is a call made through Claude in Chrome, the browser integration that Claude Code turns on with `--chrome`, `/chrome` or user settings. Claude Code 2.1.290, released October 5, 2026, gave each `browser_batch` call 90 seconds before it is reported as timed out. The limit in earlier versions was 60 seconds.